**Q: What happens when I send Claude's Computer Use API a screenshot that's too big?**

The API shrinks it before the model sees it. Anthropic's May 2026 computer use guide, which covers the Claude 4.6 family (Opus 4.6, Sonnet 4.6, Haiku 4.5) and Opus 4.7, explains the mechanism. The model looks at the screenshot and returns click coordinates in the coordinate space that you specified with `display_width_px` and `display_height_px`. The API, however, has internal processing limits on image size, and an image that exceeds them is downscaled first. The model then chooses its clicks from a degraded version of the image, while your harness, the code that executes the clicks, expects coordinates aligned to the original resolution.